Most Claude Code sessions save their system prompt at the first request and keep reusing it, but one startup mode does not do this on its own. If the session is not a cloud session and was started in bare mode, no prompt is recorded unless the user asks for it with `--system-prompt-snapshot on`. Either of two triggers puts Claude Code in that mode: passing `--bare` or setting `CLAUDE_CODE_SIMPLE=1`.

```bash
CLAUDE_CODE_SIMPLE=1 claude --system-prompt-snapshot on
```